`request_id` and `resources` are two optional fields of the `platform_federated_authentication` activity in the Claude Compliance API feed (`GET /v1/compliance/activities`), which records OIDC token exchanges and OAuth app authentication attempts. `request_id` is the Anthropic API request identifier, provided for correlation, for example "req_01HXZ4K7M9P2QR5T8V6W3Y1N0B". `resources` is an array that lists the resources involved in the exchange. Every object in it has a `type` string for the kind of resource and an `id` string for its identifier.